Someone who hosts applications on Render and wants a Claude plugin for that work can find one in the plugin marketplace on claude.com. Its listing names three jobs, which are to deploy, debug and monitor applications on Render. The plugin shares its name with the place where those applications run: it is called Render.